**The `/imessage:configure` skill**

The iMessage plugin, `imessage@claude-plugins-official`, is kept in Anthropic's claude-plugins-official GitHub repository and connects iMessage on macOS to a Claude Code assistant. Its `/imessage:configure` skill checks the channel setup and reviews the access policy, the rules that decide whose texts reach the assistant. The skill is meant for a user who asks to configure iMessage, asks how to set it up or who can reach them, or wants to know why texts aren't reaching the assistant.

Showing status is the skill's only job. A user can invoke it directly, any arguments passed to it go unused, and its front matter allows two tools:

```
user-invocable: true
allowed-tools:
  - Read
  - Bash(ls *)
```

There is little to configure because the plugin reads `~/Library/Messages/chat.db` directly. It has no token to save and no `.env` file. At the operating-system level it needs Full Disk Access and a one-time Automation prompt that appears when the server first sends; the skill cannot check that prompt.

Full Disk Access can be checked. The skill runs `ls ~/Library/Messages/chat.db`, and a failure with "Operation not permitted" means access isn't granted. The fix is to grant it to the terminal, or to the IDE if Claude Code runs there, under System Settings → Privacy & Security → Full Disk Access. The server can't read chat.db without it.

The skill then tells Claude to show the direct-message (DM) policy with a one-line meaning, the count and handles (phone numbers or emails) of allowed senders, and, only when the policy is `pairing`, the pending pairings with their codes. The report ends with a concrete next step based on the state found.